**Trusted certificates that Claude Code refuses**

Being trusted is no longer enough for a root or intermediate certificate to be accepted by Claude Code. If it lacks the marking of a certificate authority, or if it is limited to some other use, it is refused, and the fix is to reissue it and remove any old copies. This rule arrived as the breaking TLS change in Claude Code 2.1.347.